**The smallest tool-using program on the Claude API**

Tool use lets Claude request a function that a developer has described to it. Anthropic's tutorial "Build a tool-using agent" teaches the technique through a calendar-management agent assembled in five concentric rings. Each ring is a full program that runs on its own and introduces exactly one new concept. The path leads from a single tool call to an agentic loop written by hand, and finally swaps that loop for the tool runner SDK abstraction.

The innermost ring is the minimal case: one tool, one user message, one tool call and one result. In the Anthropic Python SDK this exchange needs two `client.messages.create` requests.

The first request carries the user's message and the tool definition. If Claude concludes that the tool is needed, the Messages API response arrives with `stop_reason: "tool_use"`. That value signals that Claude has paused and is waiting for a result. The response's content holds a `tool_use` block with three pieces of information: the name of the tool, a unique `id` for this call, and the structured `input` arguments.

Between the two requests, the work belongs to the developer. For a developer-defined tool such as the tutorial's `create_calendar_event`, the application executes the operation itself. A real system would call its calendar API at this point, while the first ring hardcodes the result to stay self-contained.

The second request delivers that result. With it in hand, Claude writes a natural-language answer addressed to the user, and `stop_reason` in this single-turn exchange is `"end_turn"`. A run of the program therefore prints two stop reasons in order: `tool_use`, then `end_turn`.